Lite eval reports from the claude-api skill, built by `build-report-lite.mjs`, are verified with fewer checks than the full viewer needs. Confirm the variant count and case count in the header, then confirm that every per-variant column contains numbers and no blanks. The remaining inspections, covering the Summary chart, the diff drawer, the Transcripts tab and the Eval table, belong to the full viewer produced by `build-report.mjs`.